**Using AWS credentials to stream a Managed Agents session**

An access key id, a secret access key and a session token replace the bearer API key in the curl example that streams a Managed Agents session's events (beta) on Claude Platform on AWS. Three arguments of the Stream Events call carry the credentials and the signing setting:

```bash
--aws-sigv4 "aws:amz:$AWS_REGION:aws-external-anthropic" \
--user "$AWS_ACCESS_KEY_ID:$AWS_SECRET_ACCESS_KEY" \
-H "x-amz-security-token: $AWS_SESSION_TOKEN"
```

No `Authorization: Bearer` header is written in that command. The method that these arguments set up is AWS SigV4 signing.